If deliveries from the Claude API to an OpenTelemetry collector keep failing with no success between them, the API eventually disables the telemetry destination (beta). How long that takes depends on a threshold set by Anthropic and kept outside the API contract. The recorded reason depends on the last failure: an invalid address on the most recent failed delivery gives `invalid_address`, and otherwise the destination's `state` shows the reason `sustained_failure`.